Product descriptions for a handmade ceramics marketplace are generated with Claude Models on Google Cloud (Anthropic managed). The organization has a Legacy Zero Data Retention (ZDR) arrangement, and its admin plans to open the existing workspace this afternoon and point it at a freshly tested Cloud Storage bucket.

Two things change that plan under Enterprise Frontier Safeguards (EFS, in beta). First, on this platform a Legacy ZDR organization's Sealed Safety Data might go to Anthropic-managed storage at first. The admin should talk to the Anthropic account team before selecting the bucket in the Claude Console or attaching it through the Admin API.

Second, in the Claude Console such an organization uses a new workspace. The admin selects the **Enterprise Frontier Safeguards** card and the bucket while creating it.